**Doesn't asking about the same document over and over just burn my Claude limit?**

My assumption was that a tenth question about one report costs my plan exactly as much as the first, so I've been rationing.

**Answer:** That assumption is wrong for content kept in a project. The Claude apps cache project content, and cached portions count less against your plan's usage limits than new content when you reference them again. The benefit grows with repetition: the more often you work with the same material, the more caching helps you. It holds only while the content is still cached. Caches lapse after a period of inactivity, and the first message after a long break counts the content in full once more.